A 60-second margin decides whether a cached Zoom access token gets reused in the partner-built Zoom plugin's token pattern. Once the clock is within `60_000` milliseconds of the stored `expiresAt` time, or when no token is cached at all, the cached value is skipped and a refresh is triggered or joined. The test is this condition:

```ts
this.state.accessToken && now < this.state.expiresAt - 60_000
```

It sits at the top of `getToken()` in the plugin's TypeScript `TokenBroker` class.